**Q: Quick sanity check: 84,000 CCUs on our marketplace invoice for Claude. Dollars? And do I still subtract our discount from that?**

It's $840.00 USD, and you don't subtract anything. One hundred Claude Consumption Units (CCUs) represent $1.00 USD of fees owed, so a single CCU is a fixed $0.01 USD and you can divide the count by 100.

Those fees are calculated at the applicable prices in the API section of the Claude pricing page (claude.com/pricing#api), after any discounts have been applied. The 84,000 already reflects whatever discount is in effect on your account, and taking it off again would count it twice. The same conversion holds for Claude Platform on AWS and for Claude in Microsoft Foundry.